**Questions and answers: loose ends in the Agent Sandbox `v1beta1` move**

These answers concern self-hosted Claude Managed Agents on Google Kubernetes Engine (GKE), where sandbox objects move from the Agent Sandbox `v1alpha1` API to `v1beta1`.

**The dispatcher logs `failed to convert object version`. What does it mean?**
On a cluster that reached 1.37.2-gke.1325000 before the move ended, it means a resource type still records `v1alpha1`. Until that changes, sandboxes neither start nor resume. Patch `status.storedVersions` to `["v1beta1"]` on the CRDs for `sandboxes`, `sandboxclaims`, `sandboxtemplates`, and `sandboxwarmpools`. Next, run `kubectl api-versions | grep agents.x-k8s.io` until only `v1beta1` appears. Finally, reinstall the sandbox chart for environments still on `v1alpha1` and update owner references for the rest.

**Is that patch safe?**
It could make all objects of a type unreadable. Google Cloud support should be asked first, unless every object was already patched to be stored as `v1beta1` on 1.36.3-gke.1767000 or a later 1.36 version.

**An admission policy rejects my Secret edits in the owner-reference loop. Can I continue?**
Yes. The loop selects objects with `kubectl -n cma get pvc,secrets,pods,services`, and you omit `secrets,` from that list.

**A session whose pre-move sandbox was deleted can't get a new one. Why?**
If you left Secrets out of the loop, look for Secrets with names starting with `<sandbox-name>-nonce`. They must be deleted whenever a sandbox from before the move is deleted.

**After reinstalling the chart, I see volumes with no sandbox. Which can I delete?**
A sandbox deleted before the owner references were updated leaves its volume. Set `kubectl -n cma get pvc` beside `kubectl -n cma get sandboxes`, and remove only the `workspace-<sandbox-name>` volumes whose sandbox isn't listed. The files on a deleted volume are permanently lost.